**Q: I have a session ID from the claude-quickstarts OpenShell demo. How do I find its sandbox and see which connections got blocked?**

Look the sandbox up by label. In this NVIDIA OpenShell demo for Claude Managed Agents, `on-work.sh` is the script that runs for each claimed session. It names each sandbox after the last 15 characters of the session ID and labels it with the whole ID. With the session ID in `$session`, select on that label, then filter the sandbox's log for its network decisions:

```sh
sandbox=$(openshell sandbox list --selector "session=$session" --names)
openshell logs "$sandbox" --source sandbox -n 500 | grep -E 'ALLOWED|DENIED' | grep -v SSH:
```

The output shows both allowed and denied decisions, with the `SSH:` lines removed.